The `messages` history of an async tools conversation on the Messages API (Claude Opus 4.8 and newer models) keeps the running result after the final result is sent. The final result is added in a later `user` message and doesn't replace the earlier block. One `tool_use_id` therefore has two `tool_result` blocks. This one stays right after the call:

```json
{ "type": "tool_result", "tool_use_id": "toolu_01", "content": "Started job 12. The tests are still running.", "status": "running" }
```

This one appears later:

```json
{ "type": "tool_result", "tool_use_id": "toolu_01", "content": "227 passed, 1 failed: test_login" }
```